An administrator who wants Claude Code plugins already installed for the organization's users can't get there by editing a repository's `.claude/settings.json`. That project file turns a plugin on for people who open the repository, and it leaves the installation of plugins from external sources, like npm packages or GitHub repositories, to each user. Pre-installation by an organization goes through managed settings instead.